The "Remove" button in a language-learning app's authoring tool never had a confirmation step. It didn't seem to need one, because trying to remove a grammar instruction pack that still held revisions always came back as an error.

That refusal belonged to the `skills-2025-10-02` beta of the Claude Skills API, where deleting a Skill (an uploaded folder of instructions for Claude) returned a 400 error while any version existed. After migrating off the beta header, `DELETE /v1/skills/{skill_id}` deletes the Skill and all of its versions in one call. A delete made through the SDK's `client.skills` or `client.beta.skills` does the same.

Since the error no longer protects the authors, the app must add its own check before it migrates, such as a prompt that warns the author that every version will go with the Skill.